Meetings, feedback, goals and updates all carry performance-management context, and one plugin on the Claude marketplace sets out to connect that context into Claude. The connection is called Lattice MCP, and the plugin that offers it is Lattice. Its marketplace entry carries the short tagline "Lattice, wherever you work."